Marta runs IT for an architecture firm whose model traffic already passes through an in-house proxy to an outside provider. She wants to give staff the desktop app on Monday, and she assumes the proxy is ready because other tools work through it.

The proxy is her LLM gateway, and she should test it first. In Claude Desktop on 3P (third-party), sessions in both the Claude and Code tabs run on Claude Code, which sends their requests to that gateway. Before rollout, Marta checks that it implements the Messages API, forwards `cache_control`, streams without buffering, returns the provider's `usage` object, and forwards provider errors and request content unchanged. She also confirms that it accepts the 1M context and per-turn control header values, accepts the tool search headers and fields, and passes the Auto mode review through.